`ServiceAccounts.Get` and `ServiceAccounts.Update` are beta methods under `client.Beta.Organization` in the Anthropic Go SDK that act on one service account. `Get` calls GET /v1/organizations/service_accounts/{service_account_id} and takes a query of type `anthropic.BetaOrganizationServiceAccountGetParams`. `Update` calls POST on the same path and takes `anthropic.BetaOrganizationServiceAccountUpdateParams`. In both signatures the service account ID is a string that sits between the context and the params value.

```go
client.Beta.Organization.ServiceAccounts.Get(ctx context.Context, serviceAccountID string, query anthropic.BetaOrganizationServiceAccountGetParams) (*anthropic.BetaServiceAccount, error)
client.Beta.Organization.ServiceAccounts.Update(ctx context.Context, serviceAccountID string, params anthropic.BetaOrganizationServiceAccountUpdateParams) (*anthropic.BetaServiceAccount, error)
```